**`disableDirectMcpSkills` and compliance on cloud providers**

`disableDirectMcpSkills`, when set to `false` in managed settings, turns on skills from Model Context Protocol (MCP) servers for Claude Code sessions on a cloud provider such as Amazon Bedrock. On a cloud provider, Claude Code doesn't check the compliance settings of your Anthropic organization. Administrators must therefore decide for themselves, before setting the key to `false`, whether their HIPAA or zero data retention requirements allow MCP skills.